A provost drafting a job description for a new technology executive wonders what such a role covers elsewhere and what kind of person ends up in it.

Jeff Rubin's path at Syracuse University offers a reference. In a Q&A with Anthropic about the university's use of Claude, Rubin, who had been teaching at Syracuse for 30 years, said he started working with the chancellor on a digital transformation strategy about five years before the interview. Two years before the interview, he was appointed the university's inaugural Chief Digital Officer, meaning the first person to hold the post. Rubin listed five areas under his oversight: enterprise security, applications, academic computing, research computing, and data and AI, which he called the newest. He added that as the strategy took shape, it became clear AI was central to every one of the university's endeavors.